How detailed a chart should be, and which metrics it should stress, depends on whether a board member, a funder or a staff member is going to read it. It also helps to know what decisions the chart is meant to inform and what patterns it should bring out. For this reason, a user asking Claude to visualize program data should supply two things beside the spreadsheet: a description of the audience and a list of key questions.